**Computer access and Routines in custom roles**

On Claude Enterprise plans, Computer access and Routines (now listed as Scheduled tasks) are capabilities found under Remote sessions on a custom role's Capabilities tab. If one of them is on for the organization, it is turned on in every custom role that includes Chat, Claude Code, Cowork, Chat and Cowork unified, or Claude in Chrome, so users' access doesn't change. Roles set to "All capabilities" or "All generally available" include both automatically. Turning either off under Remote sessions restricts it for that role.